Custom Agent Skills do not sync across surfaces, where a surface means the API, claude.ai, or Claude Code. A Skill uploaded to the API is unavailable on claude.ai and in Claude Code. The reverse holds as well: Skills set up on those surfaces are not available through the API. Each surface requires its own uploads and its own management.